**Turning an AWS signature into a Claude API access token**

Proof of identity signed by AWS can be converted into Claude API access in one HTTP call. The caller sends JSON in which `grant_type` is `urn:ietf:params:oauth:grant-type:jwt-bearer` and `assertion` is the JSON Web Token, together with `federation_rule_id`, `organization_id`, `service_account_id` and `workspace_id`. If the token is accepted, back come an `access_token` prefixed `sk-ant-oat01-` and an `expires_in` value in seconds. This Workload Identity Federation exchange takes place at `https://api.anthropic.com/v1/oauth/token`.